**Generated tests that have already been run**

Ingrid, a QA engineer at a travel booking company, has used generated tests before and found that many failed on first run or skipped obvious cases. She now budgets an afternoon to run and repair each batch by hand.

Claude Code, a coding agent that edits files and runs commands, includes the run in its own work. Ingrid names a source file and a reference test directory:

```
> add tests for @src/billing/invoice.ts — cover the edge cases around partial refunds. match the style of the existing tests in tests/billing/
```

Claude Code reads both the source file and the reference directory, generates a new test file in the existing style, and runs it to confirm the tests pass. If obvious coverage gaps remain, it flags them and asks whether to address them, leaving that decision to Ingrid.